**Where do `jwks_uri`, userinfo and revocation point?**

*Split metadata, Claude Enterprise MCP tunnel. Unsure about the less obvious endpoints.*

Decide by caller. Claude gets the route's tunnel hostname for `issuer`, the token and registration endpoints, and any revocation or userinfo endpoint. Browsers call `authorization_endpoint`, so give it a hostname they can reach. The MCP server uses `jwks_uri` and any introspection endpoint, which therefore remain on a hostname reachable from that server. Leave `S256` in `code_challenge_methods_supported`. An excerpt of the authorization server's document:

```json
{
  "issuer": "https://auth.abc123.tunnel.anthropic.com",
  "authorization_endpoint": "https://sso.example.corp/authorize",
  "token_endpoint": "https://auth.abc123.tunnel.anthropic.com/oauth/token",
  "registration_endpoint": "https://auth.abc123.tunnel.anthropic.com/oauth/register",
  "code_challenge_methods_supported": ["S256"]
}
```